The first content block of a Claude Fable 5.2 response can be reasoning instead of the answer, because `thinking` blocks precede the rest. Messages API code written for Claude Opus 5 with thinking disabled may assume otherwise by reading `content[0].text`. The fix is to choose blocks by their `type` field. Such workloads also face a budget change: thinking can't be turned off on `claude-fable-5-2`, and it counts toward the same limit as the response text, so reconsider the value of `max_tokens`.